# How to define a custom tool for the Claude beta Messages API

A custom tool (`BetaTool`) is a JSON object that describes a tool the model can call in `tool_use` blocks. These steps build one.

1. **Pick a name.** `name` is required, and it is how the model calls the tool. It must be 1 to 128 characters long and match `^[a-zA-Z0-9_-]{1,128}$`, which permits letters, digits, underscores and hyphens.
2. **Write the input schema.** `input_schema` is the other required field. It is a JSON schema with `type: "object"`, plus optional `properties` and `required`, and it defines the shape of the `input` the model will produce.
3. **Describe the tool thoroughly.** `description` is optional, but it should be as detailed as possible, since more information about what the tool is and how to use it leads to better performance. Plain sentences here can reinforce important parts of the schema.
4. **Decide on validation.** Setting `strict` to true guarantees schema validation on tool names and inputs.
5. **List the callers if needed.** The optional `allowed_callers` array accepts four values: `"direct"`, `"code_execution_20250825"`, `"code_execution_20260120"` and `"code_execution_20260521"`.

```json
{
  "type": "custom",
  "name": "get_stock_level",
  "description": "Returns the number of units in stock for one product. Pass a single SKU exactly as it appears in the catalog. Call once per product.",
  "input_schema": {
    "type": "object",
    "properties": {"sku": {"type": "string"}},
    "required": ["sku"]
  },
  "strict": true,
  "allowed_callers": ["direct"]
}
```

The `type` field may be `"custom"`, null or omitted. A definition can also include `input_examples` and `cache_control`.